The Intercom MCP Server is described in its Claude marketplace listing as useful beyond the support team. Because the server gives AI tools access to Intercom customer data, the listing says, teams across a business can use that data in their own workflows. The result it claims is that "Every team can act with clearer visibility into what customers need."